Sofia is writing an internal evaluation of an AI code review example. She needs its measured numbers, the instructions given to each agent, and a way to test her local copy without paying for model calls.

The `pr-review-crew` quickstart in anthropics/claude-quickstarts keeps each of these in a set place. The measured tables are in `tables.py` and `results/`, and one command prints them:

```bash
python tables.py
```

The `prompts/` folder holds each agent's prompt, which is where Sofia reads what the bug hunter, verifier, skeptic, patcher and reviewer are told. The `tests/` folder contains offline tests that make no model call, which suits checking a copy without API spending. If her report also covers automation, `ci/` holds the workflow and the code it runs on GitHub.